Four tools are allowed when Claude reviews a pull request in the automatic review examples: `mcp__github_inline_comment__create_inline_comment`, `Bash(gh pr comment:*)`, `Bash(gh pr diff:*)` and `Bash(gh pr view:*)`. They are written as one quoted string:

```
--allowedTools "mcp__github_inline_comment__create_inline_comment,Bash(gh pr comment:*),Bash(gh pr diff:*),Bash(gh pr view:*)"
```

Whether or not progress tracking is on, the examples in Claude Code Action's `docs/solutions.md` place this flag in the `claude_args` input of `anthropics/claude-code-action@v1`.